**Q: We have an orchestrator script in a `limited` sandbox that lists environments, updates a deployment and then archives old agents. Which steps survive?**

With a key from the session's organization, listing and archiving survive and the update doesn't. In Claude Managed Agents (beta, header `managed-agents-2026-04-01`), that key can read and archive agents, sessions, environments and deployments from a `limited` cloud sandbox, and it can delete sessions and environments. Creating or updating any of those four resource types returns 400.

A key from another organization loses all three steps. Creates and updates return 400 or 403, and other requests for these resources, reads included, return 403. All of these errors reach sandboxes in stages from December 14, 2026, so move the update step out even if it runs today.